Climbers who text a gym's bot to reserve a belay lesson get back a dump of Python objects. The lesson is booked, but the developer converts the entire final response to a string and sends that.

A Claude API response's `content` is a list of typed blocks. Once the agentic loop has ended, meaning `stop_reason` is no longer `"tool_use"`, the answer meant for the user sits in a text block of the last response. With Anthropic's Python SDK and a response from `claude-opus-5-6`:

```python
while response.stop_reason == "tool_use":
    ...  # run tools, append results, reassign response

final_text = next(block for block in response.content if block.type == "text")
print(final_text.text)
```

The `next(...)` expression returns the first block whose `type` equals `"text"`, selecting by type and not by position. Its `.text` attribute is the natural-language string that the bot should put in the text message.